Tomás runs observability for a university computing group. A small script produces the authentication headers that his metrics collector expects, and he was about to copy it onto forty research servers so that remote Claude sessions could report in.

He can skip the copying. For an SSH remote session in Claude Desktop, where Claude Code runs on a remote host, the `otlpHeadersHelper` runs on the device, the computer running Claude Desktop, and not on the host. It runs at session start, and the remote session keeps the OpenTelemetry headers from that run for its lifetime. Tomás should make sure the helper works on researchers' devices. He should also plan for the timing: a researcher who leaves a session open for a long analysis continues with the headers produced when that session began.